**`MEMORY.md` read limits in Claude Code**

`MEMORY.md` is the index file for Claude Code's auto memory, and it has two read limits: 200 lines and 25KB. At the start of a session, Claude Code loads the index only up to whichever limit it reaches first. Any content beyond that point is dropped, and the drop happens again every time the index is read. An index with many short lines can hit the line limit first, while one with fewer but longer lines can hit the size limit first.